Three contractors join Meera's startup on Monday, and the company pays for Claude through a Claude Console account. Her plan was to open the Claude Code workspace, generate an API key for each person and send the keys over chat.

That plan should be dropped: API keys should not be created manually in the Claude Code workspace. To give people Claude Code access on a Console account, Meera adds them directly to the Console organization with either the Claude Code User role or the Developer role, and nothing more is needed on her side. Each contractor then opens Claude Code and runs:

```
/login
```

At the prompt, they select the intended Console account, in this case the startup's.